Agents, sessions and environments each have a path in the Claude API: `/v1/agents`, `/v1/sessions` and `/v1/environments`. A developer wondering whether Anthropic's client libraries cover them can expect that they do, and that related resources are covered too. This coverage is the Managed Agents support included in the Anthropic SDKs, and it carries beta status.